After running a check on his software company's product pages, Ibrahim faces a long list of Semrush suggestions for improving them. His team has time for only a few this month, so he needs a basis for ranking the list.

The `semrush-on-page-opportunities` skill is built for that ranking. It comes with Semrush Skills - Automations.app, a plugin listed in the Claude marketplace, and it prioritizes ideas from the Semrush On Page SEO Checker.

Four criteria drive the prioritization: intent, user utility, competitor evidence, and first-party performance. In Ibrahim's terms, these are what searchers are after, how useful a change is to visitors, what competitors show, and how his own pages perform. Once he has added the plugin with the listing's "Add to Claude" link, he can use the skill to order the On Page SEO Checker ideas by those four criteria.